**Forum thread: my browsing agent's history keeps growing**

**Question.** I run a Python agent on the Claude API with Claude Opus 5.6 and the browser use tool (`browser_toolset_20260801`). After dozens of pages, the transcript is full of old `read_page` results and thinking blocks that no longer matter. Can I drop them without breaking the conversation? Would moving to Managed Agents or another model help?

**Accepted answer.** Managed Agents is ruled out for this agent, since the browser use tool isn't available there. If you change models, stay within the ones that run the tool: Claude Opus 4.8 and later, Sonnet 5 and later, Haiku 5.5, and Fable and Mythos models.

What you describe is the use case for context editing, which is in beta. It prunes stale tool results and thinking blocks, removing them without replacement, and leaves the conversation structure intact. Send requests through `client.beta.messages.*` with beta `context-management-2025-06-27`, then choose a strategy type in `context_management.edits`.

For the old page contents:

```json
{"context_management": {"edits": [{"type": "clear_tool_uses_20250919"}]}}
```

For the thinking blocks:

```json
{"context_management": {"edits": [{"type": "clear_thinking_20251015"}]}}
```

One caution applies to your model. Claude Opus 5.6 is not warned before tool results are cleared, and the same holds for Claude Sonnet 5.6. A figure read on page two can disappear before the model has stored it. Run a long session and check that it saves what it needs to memory in time. For a tool whose results have to remain, list it in `exclude_tools`.